# Startup settings in the Claude Code VS Code extension

Four settings govern how the Claude Code extension for VS Code starts Claude Code. Each full name begins with `claudeCode.`, and searching VS Code's settings for that full name brings the setting up.

**`claudeCode.environmentVariables`** starts as an empty list, `[]`. It supplies environment variables to sessions in the chat panel, the extension's graphical conversation view. Every entry is an object with a `name` field and a `value` field:

```json
{
  "claudeCode.environmentVariables": [
    { "name": "CLAUDE_CONFIG_DIR", "value": "/home/dana/claude-config" }
  ]
}
```

The variable in this example has a rule of its own. When `CLAUDE_CONFIG_DIR` is set through this list, its value must be an absolute path. The extension leaves `~` unexpanded, and it ignores a relative value.

**`claudeCode.usePythonEnvironment`** is `true` by default. It activates the workspace's Python environment when Claude runs, and it needs the Python extension in order to do so.

**`claudeCode.disableLoginPrompt`** defaults to `false`. Turning it on skips authentication prompts, which is meant for setups that use a third-party provider.

**`claudeCode.claudeProcessWrapper`** has no default value. It names the executable that launches the Claude process. Where the extension build carries a bundled Claude Code binary, the path of that binary is handed to the executable as its first argument. Some builds include no binary for a given platform, and in that case the setting should point at a separately installed `claude` binary.